It is very hard to believe how powerful the tools have become until one forces oneself to play with them. That view came with a second claim, made in 2026 about "the latest models" as a group: that they had reached an inflection point in being able to figure things out. Both belong to DoorDash co-founder and CTO Andy Fang, who was discussing his use of Claude Code with its creator, Boris Cherny, in Anthropic's Office Hours series.